**MCP output limit in the Claude Agent SDK**

The MCP output limit caps the size of a result from an MCP (Model Context Protocol) tool, and the Claude Agent SDK applies the same limits as Claude Code. When a successful tool result with no image content is larger than 25,000 tokens, Claude Code saves the output to a file. It then replaces the tool result with an error message that names the file path, which lets the agent read the output back in portions.